How can an interface indicate progress while Claude Opus 5.6 or Claude Sonnet 5.6 is still reasoning? With `display` set to `"summarized"` in a streamed Claude API request, both models send the thinking summary after reasoning finishes, which leaves a pause before the summary is printed. The summary cannot act as a status display during that stretch. The feature to use for status in the pause is thinking titles.